The CSV export of the integration-management skill, in Anthropic's corporate-legal plugin, writes the post-closing integration tracker with one row per item. A column named `section` shows which part of the tracker each row belongs to, and the remaining columns vary from one part to another. For workplan items, the columns are:

```
id, phase, description, owner, workstream, priority, deadline, status, blocker
```